Graduate student Nikhil wrote his own socket client to collect live chat from Zoom seminars for a sentiment study. The handshake works and data arrives, but the connection soon dies. In his logs he finds incoming messages of type 12 that his code ignores.

Those messages are the heartbeat of Zoom Realtime Media Streams (RTMS), the WebSocket-based service that delivers live Zoom audio, video, screen share, transcripts and chat to a backend. According to the zoom-rtms skill in the partner-built Zoom plugin (GitHub repository anthropics/knowledge-work-plugins), the heartbeat is mandatory. The client must respond to `msg_type` 12 with `msg_type` 13, or the connection dies.

Nikhil's fix is to add a branch to his message handling that sends a `msg_type` 13 reply whenever a `msg_type` 12 message arrives. The skill also notes that RTMS doesn't auto-reconnect, so restoring a dead connection is his job.